During a hack day at a translation startup, an intern's side script fetches a token from the company's identity provider and successfully authenticates to `auth.claude.com` as the production app. Nobody intended that.

This follows from how Claude Platform OAuth (beta; behavior can change) treats a client assertion, the JWT that authenticates an app. `auth.claude.com` accepts any JWT from the app's identity provider that matches the app's subject pattern and claim conditions. If those settings are broad, other workloads under the same provider can qualify, and the script's token did.

The fix is in the app's client authentication settings, where both can be narrowed. The team tightens the subject pattern so that it matches only the real back end's `sub`, such as `workload:prod:claude-integration-backend`, and narrows the claim conditions as well.